A person who runs Claude Code on a Free, Pro, Max, or Ultra plan uses it under Anthropic's Consumer Terms of Service. Someone who runs the same tool on a Team or Enterprise plan, or as a Claude API user, falls under a different agreement, Anthropic's Commercial Terms of Service. A Max subscriber and a Team member therefore read different terms to learn what governs their Claude Code use.